A swim coach's app is gaining two features: reading times from several photos of a meet's results board, and commenting on a short video of a flip turn. The developer's prototype, built on an earlier Claude model, confused numbers between photos.

Claude Opus 4.5 and Claude Opus 4.6 have improved vision compared with previous Claude models. They perform better on image processing and data extraction, particularly when multiple images are in context, which matches the results-board job. The gains carry over to computer use, where these two models interpret screenshots and UI elements more reliably, should the app later need Claude to operate a meet-entry program.

Video is handled by breaking it into frames. The developer extracts frames from the flip-turn clip and sends them to Claude Opus 4.5 or Claude Opus 4.6 as images for analysis.